# A notice lands in an engineering inbox

Priya maintains a small app that drafts replies for a property-management company, and it has called the same model through the API for a year. A colleague asks whether they can leave it alone for another season.

They cannot leave it alone if that model is Claude Opus 4.5. On November 23, 2026, Anthropic announced that Claude Opus 4.5 is deprecated and told API users to move apps that call it to a newer model before it retires. Deprecated means the model is headed for retirement, and once it retires on a platform, requests to it there fail.

Priya's first step is to check which model her app calls. On the Claude API, Claude Opus 4.5 has the ID `claude-opus-4-5-20251101`. If she finds it, she has until January 22, 2027, the Claude API retirement date, to move.